**Can Claude Code help with a teammate's PR, or only my own code?**

It can help with theirs too. Copy the URL of the pull request, paste it into the Claude Code prompt, and ask Claude to walk you through the diff, meaning the set of changes that the pull request makes. A request can be as short as this, with the real link in place of the placeholder:

```
<PR URL> walk me through the diff
```

Reviewing someone else's work is part of Claude Code's git support, alongside writing commits, creating branches and opening pull requests for your own changes. The two ingredients for a review are the pull request URL and the request for a walkthrough.